**New to Claude Managed Agents. I can see events arriving in Python, but where is the text the agent actually wrote?**

The agent's words arrive in events whose `type` is `agent.message`. Such an event has a `content` field holding blocks, and each block has its own `type`. Loop over `event.content`, keep the blocks where `block.type == "text"`, and read `block.text` from them.

With the Anthropic Python SDK's beta sessions API, printing the output as it arrives looks like this:

```python
with client.beta.sessions.events.stream(
    session_id=session.id,
) as stream:
    for event in stream:
        if event.type == "agent.message":
            for block in event.content:
                if block.type == "text":
                    print(block.text, end="", flush=True)
```

A complete loop also handles paused tool calls and the session status events that end the turn.